**I sent my Claude chat link to just one person, so it's private, isn't it?**

I only messaged the public link to my brother. Is there a setting so that it opens for him and nobody else?

There isn't, and the link still counts as public. Claude's public links for shared chats, offered on Free, Pro, Max, and Ultra plans, can't be restricted to particular people. Sending the link privately does mean it won't turn up in search results on its own. But your brother, or anyone else who gets hold of it, can forward it or post it, and it will open for whoever receives it.